**Q: Letting an AI touch my firewall makes me a bit nervous, honestly. A colleague told me the CrowdSec skill for Claude asks first before doing anything like wiping decisions. Did she get that right?**

She did, going by the plugin's listing in the Claude marketplace. The listing says that the CrowdSec skill "enforces safety confirmations before destructive operations like purging all decisions or mutating firewall state." Those two operations, purging all CrowdSec decisions and changing the state of the firewall, are given as examples of destructive operations that require a confirmation first. The skill installs, configures, manages and debugs the CrowdSec Security Engine directly from your terminal, and its scope includes bouncer deployment for iptables and nftables.